A small business owner who finishes a month-end reconciliation and signs off on it receives two files: an Excel workbook called `close-packet-[YYYY-MM].xlsx` and a PDF called `close-packet-[YYYY-MM]-summary.pdf`, with the year and month filled in. They land on the Desktop unless the user names another path, and Claude is instructed to confirm where they were saved. Together these files are the close packet, produced at Step 8 of month-end-prep, a skill in Anthropic's Small Business plugin.